**Full file paths in a "path escapes plugin directory" message**

A Claude Code "path escapes plugin directory" message that shows the full path of one of a marketplace plugin's own files means the file was skipped. Claude Code couldn't confirm that it is inside the plugin, or inside its marketplace when the plugin belongs to a local marketplace. The component names are `hooks` for `hooks/hooks.json`, `monitors` for `monitors/monitors.json`, and `skills` for a `SKILL.md` at the plugin root.

```text
hooks path escapes plugin directory: /home/user/my-marketplace/my-plugin/hooks/hooks.json — it resolves to /home/user/dotfiles/hooks.json, outside the plugin directory and its marketplace directory
```